# Pull Request: Replace the Retired Claude Haiku 3 Model in the Ticket Tagger

**Problem.** The ticket tagger calls the Messages API on the Claude API, and every request comes back as a 404 `not_found_error`. The service is configured with `claude-3-haiku-20240307`, which was deprecated on February 19, 2026 and retired on Anthropic-operated platforms on April 20, 2026.

Nobody saw errors between those dates because a Deprecated model is still functional, although it is no longer recommended and is likely to be less reliable than an Active one. A Retired model is unavailable, so requests to it fail.

**Change.**

```diff
- TAGGER_MODEL=claude-3-haiku-20240307
+ TAGGER_MODEL=claude-haiku-5-5
```

**Haiku models considered.**

| Model | State | Date |
| --- | --- | --- |
| `claude-3-5-haiku-20241022` | Retired | February 19, 2026 (deprecated December 19, 2025) |
| `claude-haiku-4-5-20251001` | Active | Retirement not sooner than October 15, 2026 |
| `claude-haiku-5-5` | Active | Retirement not sooner than October 7, 2027 |

Claude Haiku 3.5 would fail in the same way. Both Active models are valid targets, since Anthropic's guidance allows a move to the recommended replacement or to another active model. I picked `claude-haiku-5-5` for its later tentative date.

**Testing.** I ran our labeled sample of tickets through the new model and attached the comparison. Anthropic advises thorough testing well before a retirement date, which we missed this time.

**Search for other old models.** In Claude Console I opened the Usage page (https://platform.claude.com/spending/api-usage), clicked **Export**, and read the CSV, which breaks usage down by API key and model. One other key is calling a deprecated model, and I have asked its owner to migrate all of that usage before the retirement date.